While proving that an Access Transparency event is in the log, you may be handed a signed checkpoint you have not seen. Hold off on comparing any hash with its root. The unfamiliar checkpoint must first show the origin you derived for your organization, carry valid signatures, and tie into the checkpoints you already trust by way of a consistency proof. This situation arises with inclusion proof responses from the Compliance API's beta transparency log, which do not always carry the checkpoint your run established.